A consultant sees that the draft appendix of a trial forecast runs well past its 2,500-word cap, and she wants to know what will be sacrificed. The copy-editing prompt of Anthropic's Clinical Trial Forecast skill tells Claude how to cut an input down to its word ceiling.

Three cuts are prescribed. Subsections about parameters that move the estimate by less than about 2 percentage points ("~2 pp") are merged into one short subsection. Restatements and background are dropped. Tables are shortened to their load-bearing rows, meaning the rows that the argument rests on.

Four things are protected however long the input is: Claude must never drop a headline number, a citation that anchors one, a figure, or a table that grounds a load-bearing step. The consultant can expect minor parameters and background to shrink first.